**Two products, two platforms, one tool server**

A solar installer is building a homeowner chat on the Claude API and a permit-tracking agent on Claude Models on Google Cloud (Anthropic managed). Both need the company's remote job-tracking tools, and the developer asks whether one approach covers them.

The MCP connector, which connects Claude to remote Model Context Protocol servers, has the same coverage on these two platforms. It is in beta for all models, through both the Messages API and Managed Agents.

Messages API requests on either platform send one of three beta headers:

- `mcp-client-2026-11-21`
- `mcp-client-2026-09-15`
- `mcp-client-2025-11-20`

The chat passes `mcp_servers` and a matching `mcp_toolset` in `tools` on each request. The agent, if built on Managed Agents, declares its servers on the agent, and each session references a vault for credentials.